**`disabled_features=mail.delete` in the Outlook manifest**

`disabled_features=mail.delete` is the manifest URL parameter that stops Claude for Outlook from deleting mail. Search the manifest for `https://pivot.claude.ai/?` and add this to the end of every URL that starts that way, or before the `#` where a URL has one:

```
&amp;disabled_features=mail.delete
```

For a URL that already carries `disabled_features`, extend the existing list instead:

```
disabled_features=thumbs,mail.delete
```